# Troubleshooting Zoom API Rate-Limit Failures: Questions and Answers

These answers come from the REST API rate-limits reference in the Zoom plugin, a partner-built Claude plugin in Anthropic's knowledge-work-plugins repository. HTTP 429 (Too Many Requests) is the status Zoom returns when a limit is reached.

**Why did my first request of the day return 429?**
Another app on the same account used the quota.

**The limits I see don't match the documentation. What should I check?**
Look at the account type, which can be Free, Pro or Business+.

**Why did I hit the daily limit unexpectedly?**
APIs in the Heavy and Resource-Intensive categories share a quota, so the two cannot be counted separately.

**Meeting creation starts failing at 100 a day. What is the cause?**
That ceiling is a per-user limit. The fix the reference gives is to use a different host.

**How do I stop concurrent DELETE errors?**
Serialize DELETE operations on the same user, so that they run one after another.

**Can my code notice a limit approaching before it gets a 429?**
The reference's `callAPIWithMonitoring` function does this. After each call it reads `X-RateLimit-Remaining` (requests left in the current window), `X-RateLimit-Limit` (the window's maximum), `X-RateLimit-Category` and `X-RateLimit-Type` (`QPS` for per-second, or `Daily-limit`), and logs them. When less than 10% of the limit is left, it slows down with `sleep(1000)`:

```javascript
const remaining = parseInt(response.headers.get('X-RateLimit-Remaining'));
const limit = parseInt(response.headers.get('X-RateLimit-Limit'));

if (remaining < limit * 0.1) {  // Less than 10% remaining
  console.warn('Approaching rate limit - throttling requests');
  await sleep(1000);  // Slow down
}
```